**Self-test: true or false on Claude OpenTelemetry coverage and data terms**

In API tracing, the Claude API sends spans to a destination, meaning the OTLP endpoint that you configure. Judge each statement before reading its answer.

**1. API tracing works only on the newest Claude models.**
False. Every model is covered.

**2. A team on Claude Platform on AWS can trace Managed Agents sessions.**
True. Both the Messages API and Managed Agents have the status Available on the Claude API, Claude Platform on AWS, and Claude Models on Google Cloud (Anthropic managed).

**3. Because API tracing is eligible for zero data retention (ZDR), every span is eligible.**
False. Eligibility is inherited from the feature behind the span. `/v1/messages` is the applicable endpoint, and restrictions apply to Covered Models. Claude Managed Agents falls outside ZDR eligibility.

**4. ZDR eligibility implies HIPAA eligibility.**
False. The two statuses are separate, and API tracing is not HIPAA eligible.

**5. A HIPAA organization can't export anything.**
False. Such an organization can export metadata.

**6. Spans from Claude SDK tracing go from your environment directly to your exporter.**
True. That route is distinct from the API's deliveries to a destination.

**7. Anthropic's retention terms govern spans stored in your observability platform.**
False. After delivery, the data sits outside Anthropic with the service that you chose. That service's retention and access controls apply, for API spans and SDK spans alike.